**Validate**, in the developer portal for Anthropic's directory, runs the directory's validation checks on a plugin. For a public repository it doesn't run the check that asks GitHub whether your connected account can push to the repository. As a result, **Validate** can pass before you've connected GitHub at all. The push-access check comes later, when you create the submission or submit it.